**Q: I'm poking around Anthropic's knowledge-work-plugins repo on GitHub. Is there anything in there for building Zoom video stuff on Linux in C++?**

Yes. The repository's `partner-built` folder contains the Zoom plugin, a Claude plugin for planning, building and debugging Zoom integrations, and one of its skills is named `video-sdk/linux`. That skill gives guidance for developing with the Zoom Video SDK on Linux. Its own description reads: "Zoom Video SDK for Linux - C++ integration for video sessions, raw audio/video capture, screen sharing, recording, and real-time communication". The file lives at `partner-built/zoom-plugin/skills/video-sdk/linux/linux.md`.